A translation agency for video-game dialogue bills studios per job. Its new cost report added "advice tokens" on top of the session total, and the numbers came out too high. The Claude Managed Agents (beta) agent runs `claude-sonnet-5-6` and consults `claude-opus-5-6` as its advisor, a model asked for guidance mid-turn.

Consultation tokens are reported in two places: the advisor thread's usage and the session's totals. Adding one to the other counts them twice. Pricing also differs from the agent's own work, because consultations are billed at the advisor model's rates, here those of Claude Opus 5.6.

To build the report, find the threads in the session's thread list whose `agent` is `{"type": "advisor", "model": ...}`, read their usage, and price it at that model's rates. Show the figure as a portion of the session total.